**Worked example: following a payment with the Etherscan connector for Claude**

Suppose a user has a wallet address and the hash (the unique identifier) of a transaction involving it, and wants to know what the wallet holds and what became of that transaction. The Etherscan connector in the Claude marketplace has tools for both questions.

*The wallet.* The connector lets Claude look up the native coin balance of any address, which is the job of `get_native_balance`. History comes in three kinds: normal, internal and token-transfer transactions. The matching tools are `get_transactions`, `get_internal_transactions` and `get_token_transfers`. Token transfer history covers three token standards: ERC-20, ERC-721 and ERC-1155.

*The transaction.* Given the hash, Claude can fetch the transaction with `get_transaction_by_hash`. Three more tools deal with its status and receipt: `get_transaction_status`, `get_transaction_receipt` and `get_transaction_receipt_status`.

*Viewing the result.* The connector offers an interactive dashboard that renders results as a visual card. It handles wallet, transaction, token and contract results, so the balance, the token transfers and the transaction in this example all fall within its range. The dashboard is optional.

*Checking the answer.* The listing states that results preserve exact addresses, hashes, amounts and timestamps so that they can be verified on Etherscan. The user in this example can take the hash and the amount from the results and compare them with Etherscan's own record.